**How an MCP server should treat the directories a client gives it**

Staying inside the boundaries a client supplies, checking every path against those locations, coping when a location stops being available, and caching the information appropriately are all things a Model Context Protocol (MCP) server SHOULD do. Before any of that, it SHOULD confirm that the client declared the `roots` capability. These recommendations apply to servers that use Roots, the feature for exposing filesystem directories and files that protocol version `2026-07-28` deprecates.